In the student template of the `k12-check-for-understanding` skill, from Anthropic's `anthropics/k12-teacher-skills` repository, a figure is an inline `<svg>` carrying `role="img"` and `aria-labelledby="i1-t i1-d"`. The two ids point to a `<title>`, which says what the figure shows in the terms the item is read in, and a `<desc>`, which gives enough detail to work the item from that text alone.

```html
<svg viewBox="0 0 420 110" role="img" aria-labelledby="i1-t i1-d"
     xmlns="http://www.w3.org/2000/svg">
  <title id="i1-t">[what the figure shows, in the terms the item is read in]</title>
  <desc id="i1-d">[enough detail to work the item from this text alone]</desc>
</svg>
```